**Desktop notifications for scheduled runs**

Desktop notifications in Claude Desktop on third-party (3P) report on scheduled tasks, which are prompts that the app runs on a schedule. Unless the user has turned them off, the app sends one when a run finishes, fails, waits for the user, or can't start. There is one further exception: when a recurring task's run finds nothing new, Claude can end the run without a notification.